# Questions new developers ask about Claude Code under the unified HIPAA configuration

These answers are for developers in a Claude Enterprise organization that has the unified HIPAA configuration applied and whose Owner has turned cloud sessions on.

**I have a repository on my laptop. Can I send it straight to a cloud session?**
No. `claude --cloud` refuses to upload a local repository, because that upload is off even with cloud sessions enabled. The session has to start from GitHub. Connect GitHub if you haven't, have the Claude GitHub App installed on the repository, and push your branch. Connecting requires an Owner to have turned GitHub on.

**Can I connect GitHub with `/web-setup`?**
That command is unavailable, since quick setup is off. Make the GitHub connection in the browser.

**Who do I ask to enable Code Review or ultrareview?**
No setting turns them on, so an Owner can't enable them. The same is true of `/big-bets` and self-hosted environments. All four remain unavailable after cloud sessions are turned on.

**Why can't I report a problem with `/bug`?**
Feedback submission is off, which makes both `/bug` and `/feedback` unavailable in the terminal. This applies under the earlier HIPAA configuration for local sessions as well as the unified one.

**I asked Claude to publish an artifact and it couldn't. Is something broken?**
Nothing is broken. Artifact publishing is off whenever the HIPAA configuration, unified or earlier, is applied, so Claude can't publish one from Claude Code.